**The five stages of a Claude Managed Agents session turn**

A user event, such as a `user.message`, is what sets a session in Claude Managed Agents (beta) in motion. A session is a running agent instance inside an environment. After the event arrives, the platform works through this sequence:

1. It provisions a sandbox, built according to the environment configuration.
2. It runs the agent loop, in which tools are chosen based on the message.
3. It runs those tools.
4. It streams events back to the application.
5. It goes idle, which the agent signals with a `session.status_idle` event.